**Pointing Claude at a Drive or Box file without downloading it**

A grants coordinator at a museum keeps budgets in Box. Each time she wants Claude's help, she downloads the spreadsheet and attaches the copy. Her employer runs Claude Desktop as a third-party (3P) deployment.

Her administrator can remove that step with `mcpFileMentionsEnabled`, which Claude Desktop v20.12914.0 (2026-12-31) added for 3P deployments. The setting is off by default. When it is `true`, users can type @ in a chat or task on their computer to reference a file from Google Drive or Box. This works only where `managedMcpServers`, the administrator's list of MCP servers, has those services.

The administrator should tell staff one detail: the text typed after @ goes to Google Drive or Box before the user sends the message.